**Review notes on a coding team's draft cheat sheet for Claude's ICD-10 connector**

A new team member drafted three cheat sheet entries for colleagues who use ICD-10 Codes, the connector that gives Claude the 2026 ICD-10-CM diagnosis codes and ICD-10-PCS inpatient procedure codes. These are the reviewer's comments.

**Draft entry 1:** "For procedures, type the name the surgeon uses, such as laparoscopic appendectomy."

*Comment:* Please revise. ICD-10-PCS relies on standardized terminology instead of common procedure names, so the `search_codes` tool should be given anatomical terms and root operations. For this procedure, the search terms are "appendix" and "percutaneous endoscopic". An example of a root operation is "resection".

**Draft entry 2:** "For Type 2 diabetes, bill E11."

*Comment:* This is wrong. "E11" is a category header, a shorter code that only groups related codes, and it is not valid for billing. The same holds for "E11.3". HIPAA compliance requires a fully specified code with maximum detail. Add a line on length as well: ICD-10-CM codes run from 3 to 7 alphanumeric characters, while ICD-10-PCS codes always have exactly 7.

**Draft entry 3:** "To see diabetes complications, look up codes one at a time."

*Comment:* The connector has a tool for this. `get_hierarchy` takes a category prefix and retrieves the full family tree beneath it, showing parent-child relationships and complication progressions. With "E11" it returns all 117 Type 2 diabetes codes, so a header that cannot be billed still works as a starting point. Suggested prompt: "Find all ICD-10 codes for Type 2 diabetes with complications. Show me the complete hierarchy".